The `/demand-received` skill, found in Anthropic's claude-for-legal litigation-legal plugin, says how to present two of the results from its portfolio cross-check of a demand letter. A type match, meaning a similar matter type with this counterparty in the past, is noted as precedent or context. It is probably a distinct matter, but it should inform the response strategy. When the search of the matter log finds no match at all, the demand is novel and Claude treats it as fresh.